An online furniture retailer stores its Claude organization's data outside the US. A developer there is planning a nightly job that would give the support team new returns-handling skills in Slack, and he wants to know whether the automation is possible before writing it.

Such a job would use the Claude Tag API, a beta open to Claude Enterprise organizations only, to add plugins to a Claude Tag Bundle. A Bundle supplies Claude with tools in the Slack channels and workspaces where it's attached, and plugins bring components such as skills, hooks, and MCP servers.

Some organizations can't add plugins through this API. They are called organizations with restricted changes, and the group includes ones that store data outside the US. The retailer therefore shouldn't plan on API-driven additions. Removals also deserve care, since an organization with restricted changes might be unable to add any removed plugin back.